On Windows, an external-command argument that holds a double-quote together with whitespace began causing a prompt in Claude Code's PowerShell tool, where it used to be auto-allowed. This hardening for PowerShell 5.1 argument splitting shipped April 1, 2026 in version 2.1.89. PowerShell tool commands also came under a formerly Bash-only command in that version, `/env`.